`AssumeConsole` must be among a principal's IAM permissions before it can open the Claude Console on Claude Platform on AWS. Of the AWS managed policies, `AnthropicFullAccess` allows it by way of `aws-external-anthropic:*`, and `AnthropicLimitedAccess` allows it only under a condition, which appears in that policy's entry in the AWS Managed Policy Reference. A custom policy may also grant `aws-external-anthropic:AssumeConsole` directly. The action does not bind to a workspace ARN, and a role limited to one workspace should not have it.